**Personal git settings and a plugin repository that won't clone**

Marek, a data engineer, can clone his team's plugin repository from a terminal because he tuned his personal git configuration for the company network. When Claude Desktop on 3P (third-party inference) clones the same repository to offer its plugins, his tweaks seem to be ignored.

That repository is a git plugin marketplace, a marketplace of plugins that the app fetches by cloning. For the clone, Claude Desktop runs the `git` installed on the device, and that `git` reads git's system-level configuration, not the user's own. Anything Marek placed in his per-user configuration doesn't apply to the app's clone.

Any git setting that the marketplace clone depends on, for example behind a proxy that inspects TLS traffic, has to be in the device's system-level git configuration. Marek asks his administrator to put it there.